# Glossary of metric terms in the Claude Enterprise Analytics API

**Active user.** A person who meets at least one of three conditions on a given day: sending one or more chat messages in Claude; having a local or remote Claude Code session that is associated with the Claude Enterprise organization and that includes tool use or git activity; or having a Cowork session with tool use or message activity.

**Chat and Cowork unified.** A product that brings Cowork's features into claude.ai chat. User activity records and skill, connector, and plugin usage hold its numbers in the `chat_cowork_unified_metrics` object. Activity summaries count its users in three fields: `chat_cowork_unified_daily_active_user_count`, `chat_cowork_unified_weekly_active_user_count`, and `chat_cowork_unified_monthly_active_user_count`.

**Classic project.** A project that bundles chats. The endpoint `/v1/organizations/analytics/apps/chat/projects` reports these projects and no others.

**Project in the new projects experience.** One ongoing conversation in which Claude coordinates related work and starts a thread for each task. Its usage comes from `/v1/organizations/analytics/projects`. The two project endpoints never share a project ID, so a complete picture of project usage takes a call to each. Classic figures exclude usage in the new experience and can fall as people adopt it.

**Connector name.** The normalized label that the connector usage endpoint returns. Different sources can spell the same connector differently, and the endpoint reduces them to one name. `Atlassian MCP server`, `mcp-atlassian`, and `atlassian_MCP` are all reported as `atlassian`.